Changing cloud providers means new outbound addresses for a live trivia game whose question writer calls Claude all evening. The developer already has a script that edits the permitted networks, and plans to swap the old range for the new one in a single run while players are online.

That plan uses the wrong steps. The ordinary flow of the IP allowlist Admin API (beta) is to read with `GET /v1/organizations/ip_allowlist` and then replace the whole list with `POST`. When the range being replaced is currently in use, Claude Platform has a separate procedure, titled "If you move traffic to a new range", to follow instead. Two behaviors of a plain write bear on a live range: anything left out of `ip_ranges` is removed, and changes can take up to 15 minutes to reach traffic, longer for some Claude Enterprise connections.